**Q: Halfway through my Claude Code session, Claude moved into a worktree. I assumed my hook would now run the worktree's copy of the script, but it didn't. Bug?**

That is expected behavior. When Claude enters a worktree during a session, Claude Code leaves `${CLAUDE_PROJECT_DIR}` unchanged, so the placeholder still points at the directory where the session started. A hook command like this one keeps running the script in that original location:

```text
${CLAUDE_PROJECT_DIR}/.claude/hooks/check-style.sh
```

Your hook still gets the worktree path, through the `cwd` field of its input JSON, which holds the worktree root once Claude has entered it. Launching with the `--worktree` flag is a different case: the session starts in the worktree, so `${CLAUDE_PROJECT_DIR}` is the worktree.